A university administrator moved Claude Desktop to the Enterprise Admin Console but left several settings blank there, counting on the old device policy to fill the gaps and to act as a backup when the network misbehaves. It does neither.

When a managed profile (macOS configuration profile, Windows registry policy, or Linux managed settings file) sets keys beyond app-behavior keys and the device is on the console's configuration, the console supplies the inference provider, restrictions, telemetry, and the update, relaunch window, and re-check keys. The profile's values, and its bootstrap server's, don't apply even where the console leaves a setting unset. A few keys still come from the profile, such as the network proxy keys and `disableWslSessions`.

The app also doesn't fall back to the profile's provider or server when it can't reach `api.anthropic.com`. He should set every setting he relies on in the console.